**Bringing back a Claude Code background session whose process died**

A session that you moved to the background with `←` or `/background` and later ended with `kill` is not restarted for you. Open agent view, the research-preview screen for Claude Code background sessions, select that row and press `Enter` to restart it yourself. When a process exits unexpectedly in other cases, recovery can be automatic: the supervisor, the background service that runs these sessions, can restart it as long as the supervisor is itself running.